Some plugin marketplaces come back on their own after you wipe Claude Code's registry file, `~/.claude/plugins/known_marketplaces.json`, by deleting it or resetting it to `{}`. On the next launch in a trusted folder, Claude Code registers again any marketplace that your user settings or managed settings list under `extraKnownMarketplaces`. For the remaining marketplaces, re-add each one with `claude plugin marketplace add <source>`.